**Claude Code said "Added" for Playwright, so it should be working, but the list shows `✘ Failed to connect`. Did I break something?**

Probably not. The `Added` confirmation from `claude mcp add` means only that the entry for your local Model Context Protocol (MCP) server was saved. It doesn't show that the startup command runs. The connection check is:

```bash
claude mcp list
```

For a server launched through `npx`, such as Playwright, the first check can report `✘ Failed to connect` while the package is still downloading. Wait a moment and run the command again. When the download finishes, the status changes to `✔ Connected`. If it still fails after a couple of retries, stop waiting and troubleshoot the connection.